**Q: Our SDK Key worked fine until now, and today the Zoom Meeting SDK for Web answers with "SDK Key is disabled". My guess is that our app got switched off in the Marketplace. Is that what this error means?**

Yes. The troubleshooting guide in the Zoom plugin from Anthropic's knowledge-work-plugins repository describes "SDK Key is disabled" (Error 3710) as a previously working key that now fails, and it names the cause as the app being deactivated in Zoom Marketplace. To resolve it:

1. Go to Zoom Marketplace > Manage > Your Apps.
2. Re-enable the app, or create a new one.